**A last question in code review**

A surf-forecast app now lets Claude pull tide readings from a remote tool server. While approving the change, a reviewer asks whether these requests are handled any differently once the answer has been returned.

The app uses the MCP connector, a beta feature that links the Messages API to remote Model Context Protocol (MCP) servers. Its data-handling status applies to `/v1/messages` requests that include `mcp_servers`:

- Zero data retention (ZDR): not eligible.
- HIPAA: not eligible.

What passes between Claude Platform and the tide server, including the tool definitions and the results of each tool execution, is kept under Anthropic's standard data retention policy. ZDR arrangements do not extend to the MCP connector, so the reviewer can treat the presence of `mcp_servers` in a request body as the sign that standard retention applies.